**Is a session error event fatal in Claude Managed Agents?**

*My C# loop breaks out as soon as it sees an error event on the stream. That seemed like the obvious thing to do.*

Breaking there is premature. A `BetaManagedAgentsSessionErrorEvent` should be logged, and the loop should continue reading. If the session does give up, it follows with an idle event (`BetaManagedAgentsSessionStatusIdleEvent`) or a terminated event (`BetaManagedAgentsSessionStatusTerminatedEvent`), and those are the events to base your exit on. The error's type is available as a string through `error.Error.Type.Raw()`.

```csharp
// For each stream event e:
switch (e.Value)
{
    case BetaManagedAgentsSessionErrorEvent error:
        Console.Error.WriteLine($"Session error: {error.Error.Type.Raw()}");
        break;
}
```

The `break` here leaves only the `switch`, so the surrounding `await foreach` moves on to the next event. These beta types are in `Anthropic.Models.Beta.Sessions.Events`.